**Q: Did Anthropic have a hand in building Agents for Amazon Bedrock? I seem to remember that it did, and that the feature used Lambda.**

Both recollections match what Anthropic said. In its September 28, 2023 announcement that Claude was generally available on Amazon Bedrock, Anthropic stated that its team had been instrumental in developing Agents for Amazon Bedrock. The feature could orchestrate and perform API calls using AWS Lambda functions. At that date, Agents for Amazon Bedrock was available in preview, and Anthropic listed it among the new experiences that Amazon Web Services (AWS) customers would soon gain access to. Amazon Bedrock is the fully managed service through which AWS customers access foundation models.